**Claude Code settings**

Settings in Claude Code are JSON keys that change how the tool behaves. They control the model it starts with, the actions it can run without asking, the files it can't read, its appearance in the terminal, and whatever an organization enforces. Claude Code loads these keys from JSON settings files, of which `~/.claude/settings.json` is one, and it looks for such files in a few locations. The location matters, because the file that supplies a setting determines who that setting applies to.